**Design Note: How MCP Server Cards Relate to the Registry and to AI Cards**

In the Model Context Protocol (MCP), the Server Card Working Group is responsible for three definitions: what counts as an MCP Server Card, the standardized document format that a card must follow, and the way a client discovers the card for a given server. Two neighboring efforts shape that work.

**The Registry Working Group.** A Server Card is something a client discovers for a particular server. A general-purpose registry or catalog of MCP servers is a separate matter, owned by the Registry Working Group and excluded from the Server Card group's scope. The two groups still share a format concern. The Server Card format should remain as close as possible to a subset of `server.json`, and coordination between the groups is required so that the formats do not diverge. For anyone drafting the card format, the direction of the relationship matters: the card is meant to approximate a subset of `server.json`, not the other way around. The wording "as close as possible" sets a goal and stops short of promising an exact subset.

**The AI Card effort.** This project, found at github.com/Agent-Card/ai-card, is external to MCP. The Server Card Working Group's in-scope task here is cross-ecosystem coordination, in the form of a recommendation to the AI Card effort on how to interact with MCP Server Cards. One question is described in the group's charter as an ongoing discussion: whether an AI Catalog can link directly to an MCP Server Card, and if so, how. A design should not assume that such direct links have been agreed on.